**Messages inside an MCP prompt**

Each message that a Model Context Protocol (MCP) server returns within a prompt pairs a `role` with a `content` value, and version 2026-07-28 makes neither one optional. The first is typed `Role` and the second `ContentBlock`. Such a message can also embed resources from the server, which is the support it adds over the similar `SamplingMessage` type. The schema name for this prompt entry is `PromptMessage`.

```ts
interface PromptMessage {
  role: Role;
  content: ContentBlock;
}
```